**Singleton Hierarchy and RUNBOOK.md**

Singleton Hierarchy (`concepts/singleton-hierarchy.md`) is a document in the Zoom plugin's `video-sdk/windows` skill. It is a 5-level deep navigation map showing how to reach every feature of the Zoom Video SDK for Windows, and the skill counts it among its most critical documents. The skill also includes `RUNBOOK.md`, listed under Operations, which holds a 5-minute preflight and debugging checklist.